A game studio sells a dialogue-writing tool to other studios and is tidying its Claude organization. One workspace seems to have no human users, and an admin proposes archiving it, assuming the step could be reversed if something broke.

Before acting, the admin should see whether it is the default workspace of the tool's Linked billing app. Linked billing is the beta feature through which customers pay for Claude API usage with their own Claude organization. The default workspace is where requests made with a customer's own access token run, and the app's **Client authentication** tab displays it.

Once even one customer is linked, that workspace should stay unarchived. Archiving it revokes every OAuth token that runs in it, and there is no undo, so the admin's assumption about reversing it is wrong.